An app that shows "Task complete" whenever a Claude Managed Agents turn ends will also show it after a user cancels. To label cancelled turns correctly, the app should set a flag when it sends `user.interrupt` and check the flag once the turn is over. The stop reason offers no help, because no interruption-specific value exists: both cancelled and naturally finished turns carry `stop_reason: end_turn`.